Prompt structure, clarity and roles are the opening subjects of Anthropic's nine-chapter GitHub course on prompting Claude. Basic Prompt Structure comes first, Being Clear and Direct is second, and Assigning Roles is third. Together, Chapters 1 through 3 make up the Beginner level of the Prompt Engineering Interactive Tutorial, which was written for models that have since been retired.